To ask for an end customer's lost model access back after a lapse in misuse review, a platform offering Claude on Amazon Bedrock contacts its Anthropic account team. This kind of loss affects the models that Enterprise Frontier Safeguards (EFS) covers, and it might happen when two conditions hold together. Anthropic has been unable to reach the platform, and nobody has responded to that customer's Safety Cases, the reports of possible misuse delivered under `review-cases/`.